A vendor manager has a signed master agreement with a new supplier and wants to know whether anything else should be on file before work starts. The gap analysis step in the vendor-check skill of Anthropic's Legal Productivity Plugin (anthropics/knowledge-work-plugins) lists what exists and what might be missing, in this format:

```
## Agreement Coverage

[CHECK] NDA -- [status]
[CHECK/MISSING] MSA -- [status or "Not found"]
[CHECK/MISSING] DPA -- [status or "Not found"]
[CHECK/MISSING] SOW(s) -- [status or "Not found"]
[CHECK/MISSING] SLA -- [status or "Not found"]
[CHECK/MISSING] Insurance Certificate -- [status or "Not found"]
```

Missing items read "Not found". Claude is also told to flag gaps that may matter for the relationship type. The skill's own example is an MSA with no DPA when the vendor handles personal data.